For a custom layout, or for integration with React or Vue, the Zoom plugin's Meeting SDK web reference points to flexible UI components that can be embedded in a page, which the Zoom Meeting SDK for Web calls Component View. When the goal is a quick integration that keeps the standard Zoom UI, the fitting option is a full-page Zoom meeting experience, known in the same SDK as Client View.